**What are the steps to run a first Claude Managed Agents session?**

*I'm brand new to this. I've installed the Anthropic Python SDK, but I can't tell what order things go in to get an agent actually doing work. Can someone give me the outline?*

There are four steps in Claude Managed Agents (beta), and each has its own namespace in the Python SDK:

1. Create an agent, which sets the model, system prompt and tools, under `client.beta.agents`.
2. Create an environment, which defines the sandbox the agent runs in, under `client.beta.environments`.
3. Start a session, a running instance of the agent that references both the agent and the environment, under `client.beta.sessions`.
4. Send a message and stream the response under `client.beta.sessions.events`.

The session comes third because it takes the IDs that the first two steps return. In step four, open the stream before you send the message.